`relaunchEnforcementHours`, shown in Claude Desktop as "Configuration relaunch window", is an integer managed-configuration key available since version 1.40609.0. It sets the number of hours that users can keep working after a configuration change that needs a restart. The accepted range is 0 to 336 and the default is 24, so leaving the key unset gives users 24 hours. A value of `0` removes the grace period and requires the restart at once.